**Q: A coworker told me the spinner tips and the terminal progress bar in Claude Code can be switched off now. True?**

Your coworker is right. Claude Code 2.1.333 turned four features into built-in plugins: the terminal progress bar, `/radio`, spinner tips and the busy mark in the tab title. The same release turned the spinner words and the turn-end words into a built-in mod. All of these can be turned off in `/plugin`.

One behavior changed along with the move: the terminal progress bar now follows the tab's busy status. To disable any of these pieces, open the plugin menu from the Claude Code prompt:

```
/plugin
```